# How to update Claude Code after a `claude_code_version_too_old` error

When the Claude Code version behind a request is below a required minimum, the API refuses the request with a 400 that carries the error code `claude_code_version_too_old`. The minimum comes either from the model you selected or from a requirement for your organization, and the message states which one applies.

**Step 1: Identify the binary that sent the request.** The API checks the version reported by that specific Claude Code binary, so that is the one to update.

**Step 2: Update it according to where it came from.** These routes apply everywhere except a self-hosted environment.

- A Claude Code you installed yourself: run `claude update`.
- The Claude desktop app: update the app.
- The binary bundled with the VS Code extension: update the extension.
- The binary bundled in an Agent SDK package: upgrade the SDK package and restart your application. If the application is a compiled single-file executable, rebuild it.

**Step 3: Check your release channel if the version is still too low.** A release channel determines which releases `claude update` moves you to. On the stable channel, the command goes no further than the newest stable release, and that release can still be older than the minimum in the message. Move to the latest channel, then run the update again:

```bash
claude update
```

When your organization pins the channel or the version through managed settings, the configuration it controls centrally, ask an admin to change the pin.

**Step 4: Start a new session.** Once the binary is updated, begin a fresh session and send the request again.